An administrator who accidentally wraps a sandbox Boolean in quotes in Claude Code managed settings still gets the intended value on v2.1.283 or later:

```json
{
  "sandbox": {
    "enabled": "true"
  }
}
```

Here `enabled` counts as `true`, and rather than warning, `/status` shows a notice requesting that the quotes be removed. A separate rule protects startup: an unreadable value must never stop sessions from launching on every machine in an organization. For that reason, the one Boolean that is discarded when invalid, rather than assumed `true`, is `failIfUnavailable`.